A pathology researcher spends his days looking at stained tissue slides from a cancer database. The images hold plenty of detail, but he cannot ask questions of a picture. He wants the content of the slides in a form he can query.

HistoPLUS is the agent described for this job. According to Owkin's listing in the Claude marketplace, the Owkin connector currently powers HistoPLUS, an agent that transforms H&E slides from the TCGA database into "granular, queryable insights." H&E slides are the input, TCGA is the database they come from, and the output is fine-grained information that can be queried.

Two details of the listing matter for his planning. The slides it names are those from TCGA, and HistoPLUS is the agent it says the connector "currently" powers. He reaches HistoPLUS through the Owkin connector, listed at claude.com/marketplace/plugins/owkin.